**Q: Where did the Sentry example for Claude Managed Agents go? The `managed_agents/sentry` folder in claude-cookbooks only has a README.**

It moved to a different repository. The Sentry × Claude Managed Agents example used to live in anthropics/claude-cookbooks under `managed_agents/sentry`, and it now lives in the Claude Quickstarts repository at `claude-quickstarts/managed-agents/sentry`:

```
https://github.com/anthropics/claude-quickstarts/tree/main/managed-agents/sentry
```

Watch the spelling if you type the path by hand. The cookbooks folder uses an underscore (`managed_agents`), while the quickstarts folder uses a hyphen (`managed-agents`). Claude Managed Agents is Anthropic's hosted runtime for stateful, tool-using agents, and this example runs a scheduled Sentry triage on it.